Valid intents, the labels that Claude may assign to a ticket, are listed explicitly in Anthropic's example ticket routing prompt. There are three of them, and they sit inside `<intents>` tags, followed by a rule that limits each request to one:

```
<intents>
<intent>Support, Feedback, Complaint</intent>
<intent>Order Tracking</intent>
<intent>Refund/Exchange</intent>
</intents>

A request may have ONLY ONE applicable intent. Only include the intent that is most applicable to the request.
```

`Support, Feedback, Complaint` is a single label despite its commas.